On launch morning, a video-game localization tool gets its first outside studio, whose producer writes: "Your help page says I'm stuck at fifty dollars a month, but the box is blank. What do I type?" The help page dates from the trial period.

The tool bills studios through Linked billing, which belongs to the Claude Platform OAuth beta and lets a customer's organization pay for an app's Claude usage. The box is the spend cap, shown on the approval page as a monthly spend limit. For a live app, the cap is optional, the amount field starts empty, and there is no practical maximum, so the producer may enter whatever budget suits the project or choose **Continue without a limit**. The required cap of $50 USD or less applies only while the app is in testing, in review, or not approved.